`tools` does not have to list the Claude API's advisor tool (beta) just because the history contains `advisor_tool_result` blocks. The API accepts such a request and keeps the blocks, though the executor model cannot consult the advisor model during it. Two conditions apply. No advisor call may still be pending, and the `advisor-tool-2026-03-01` beta header must still be sent. The header covers the advisor result blocks and does not cover thinking blocks, so a history that also contains thinking blocks is an exception and can get a 400 error.